monday CRM, a plugin in the Claude marketplace, can build a pipeline from scratch, according to its listing. The same listing says it can start the day with a ranked deal briefing and spin up a forecast dashboard. These three tasks belong to the plugin's broader purpose, which is letting users run their monday CRM in plain language.